**Does a private identity provider need its own path through the tunnel?**

Suppose an MCP server is already reachable from Claude Enterprise through an MCP tunnel, but its identity provider, the OAuth authorization server, answers only inside your network. Member sign-in from Claude stays broken until Claude's requests to that provider travel through the tunnel as well. Setting up OAuth sign-in through the MCP tunnel makes that change. You can leave it out if the provider is public, advertises public endpoint URLs, and doesn't shut Anthropic out with a source-IP allowlist.